**500 characters to tell a user why**

An AI security server built for Inference hooks, a Claude Enterprise feature in which Anthropic asks that server for allow or deny verdicts, gets up to 500 characters to address the person whose request it rejects. A 700-character message is cut down to the limit. The text is displayed only for denials, so sending it with an allow has no effect. When the denial concerns a file rather than a prompt, meaning it answers a file frame, delivery to the user isn't assured. The verdict field that carries this message, as a string or null, is `deny_reason`.